Lena has a short task that must happen whenever she sits down with Claude Code, whether she is starting fresh in the cloud, resuming yesterday's session or working on her own machine. She put it in her cloud environment's startup Bash script and found that it often doesn't run.

Timing explains it. A setup script runs only in cloud sessions, before Claude Code launches, and it is skipped when a cached environment exists, meaning a filesystem snapshot saved from an earlier run. A SessionStart hook runs after Claude Code launches, on every session including resumed ones, and in local as well as cloud sessions.

Lena's task fits a SessionStart hook, defined in a settings file such as her repository's `.claude/settings.json`. The order is fixed when a cloud session starts: a setup script that runs at all comes before launch, and the hook comes after.